A team lead at a software company is writing a one-page cheat sheet for three new product analysts. He wants it to say what to type for each kind of job, from a first look at a table to a last check before a report goes out.

The Data plugin for Claude gives him six slash commands, which are commands that begin with a forward slash:

- `/analyze` answers ad-hoc data questions.
- `/explore-data` profiles a dataset's shape and quality.
- `/write-query` writes optimized SQL with best practices.
- `/create-viz` makes Python visualizations.
- `/build-dashboard` builds interactive HTML dashboards with filters and charts.
- `/validate` runs QA (quality assurance) on an analysis before sharing.

Each command matches one type of task, so the cheat sheet can pair a job with the command that does it.